A school-bus routing company has an agent that plans one district's routes by delegating to helpers. Now a statewide planner is wanted, with the district planner working underneath it.

Claude Managed Agents (beta) doesn't allow that nesting. An agent with `multiagent` set, whichever of the two types it uses, can't be put on another agent's roster, the set of agents that a coordinator delegates to. It also can't be listed in another agent's `workflows.predefined_agents`, the agents available to a dynamic workflow run.

Since the district planner has `multiagent` set, the statewide planner can use it in neither place. A workable design gives `multiagent` to the statewide planner and creates a separate district agent without it, which can then be rostered or listed and runs with its own configuration.